**The `/v1/messages` log line in "Multi-document agents"**

`https://api.anthropic.com/v1/messages` is the Anthropic endpoint that receives LlamaIndex's requests to Claude in the Claude Cookbook tutorial "Multi-document agents" (Python, published March 2, 2024). The notebook sets its root logger to the INFO level:

```python
import logging

logger = logging.getLogger()
logger.setLevel(logging.INFO)
```

It also attaches an INFO-level `StreamHandler` that writes to `sys.stdout`. With logging at INFO, the requests show up in the notebook output as this line:

```
HTTP Request: POST https://api.anthropic.com/v1/messages "HTTP/1.1 200 OK"
```